`/close` is a command included in Unpaid Intern, the Claude marketplace plugin described in its listing as a free second brain for work. It produces four things, according to that listing: a day log, the live threads, the unfinished work, and the first move for the next session.